With ten minutes before his first meeting, a deputy general counsel named Liam wants to know where in his morning summary to look first. He runs `/brief daily` from the legal plugin in Anthropic's anthropics/knowledge-work-plugins repository. The `/brief` skill's template, headed `Daily Legal Brief -- [Date]`, has seven sections:

1. Urgent / Action Required, sorted by urgency
2. Contract Pipeline, split into Awaiting Your Review, Pending Counterparty Response and Approaching Deadlines
3. New Requests received since the last brief
4. Calendar Today
5. Team Activity
6. This Week's Deadlines
7. Sources Not Available

Items needing immediate attention sit at the top, so Liam starts there. The last section deserves a glance too, because it lists any sources that were not connected or returned errors, which tells him what the brief could not check.